**Q: I've been assuming `task_started` always shows up before the `background_tasks_changed` that lists the new task. Is that order guaranteed in the TypeScript Agent SDK?**

No, that order is unspecified. The TypeScript Agent SDK guarantees the position of `background_tasks_changed`, the message carrying the full live set of background tasks, in one case only: when a task ends, its `task_updated` and `task_notification` messages arrive before the `background_tasks_changed` message that drops it from the list.

Apart from that case, ordering relative to the per-task events is unspecified. Write your handler so that it copes with a `task_id` in the `tasks` array that it hasn't yet seen in a `task_started` message. `background_tasks_changed` requires Claude Code v2.1.203 or later.